**Three launch Integrations compared: Zapier, Atlassian and Intercom**

When Anthropic introduced Integrations for Claude on May 1, 2025, as a way to connect apps and tools to Claude, users could choose among 10 popular services: Atlassian's Jira and Confluence, Zapier, Cloudflare, Intercom, Asana, Square, Sentry, PayPal, Linear and Plaid. Anthropic said more would follow from companies like Stripe, GitLab and Box. It described three of the launch services in some detail, and each serves a different kind of work.

**Zapier** is about reach. The service connects thousands of apps through pre-built workflows, and its Integration lets Claude access those apps, along with the user's own custom workflows, through conversation. Anthropic's examples were automatically pulling sales data from HubSpot and preparing meeting briefs from the user's calendar.

**Atlassian's Jira and Confluence** concern product and task work. With access to them, Claude can collaborate on building new products and managing tasks. It can also work in bulk, summarizing and creating multiple Confluence pages and Jira work items at once.

**Intercom** deals with user feedback. A person can chat with Claude to identify patterns and debug, drawing on Intercom's conversation history and user attributes, and can manage the workflow from user feedback to bug resolution in a single conversation. Anthropic also noted that Fin, Intercom's AI agent, had become an MCP client, meaning a client of the Model Context Protocol, the open standard that connects AI apps to tools and data. In that role Fin can take actions such as filing bugs in Linear when users report issues.